A quality reviewer needs a readable record of how one authorization request was assessed, something she can open as a file and read from top to bottom. Step 5b of the Intake & Assessment subskill in the Prior Authorization Review skill (anthropics/healthcare repository) produces it. Claude generates a detailed, human-readable audit justification document in Markdown, whose stated purpose is regulatory compliance and review. The file is written to `outputs/audit_justification.md`, and its footer gives a timestamp and the system version.

Claude tells the user "Generating audit justification document..." when it begins, and displays "Audit justification document created - outputs/audit_justification.md" when the file is written. The step follows the medical necessity assessment in Step 5, and the report covers the decision, the evidence and the validation checks.